**Worked example: a request for "cinematic angle changes"**

Suppose a user asks Claude, working with the QuickDesign skill from the anthropics/claude-plugins-community repository, for a three-segment video with "cinematic angle changes". The segments will be generated with Seedance R2V, the reference-to-video capability that the QuickDesign CLI lists under Seedance 2.0.

That phrase is one of the skill's examples of explicit opt-in, alongside "alternate angles each segment" and "cut to close-up at the punchline". A framing progression is allowed only on such a request and is not to be applied silently. Here it is allowed, so the opening frames can tighten step by step:

```
Seg 1 first frame: "Wide medium shot framing chest-up, environment visible"
Seg 2 first frame: "Medium close-up framing shoulders to top of head"
Seg 3 first frame: "Close-up framing face only, eyes and mouth dominant"
```

The tightening happens at the cuts and not inside a segment. A draft containing "Slow push-in motion" or "The camera slowly zooms in toward her face throughout the shot" would need those lines removed, since the skill's reference file `first-frame-not-camera-motion.md` lists both as phrasings to avoid. "The camera pulls back gradually" and "Static camera holding the position steady" are on the same list.

After its framing line, each segment continues with the identity anchor `@Image1`, the scene or setting (pinned with "in the same exact setting" if location continuity matters), an action line, quoted speech, and lighting/format. Camera-motion verbs stay out, exactly as they do when all segments share one framing.

For the action line, "Around the third second she lowers her hand from the wall, takes a small step back" is acceptable because it describes the character. The file says Seedance R2V respects such lines well but ignores or randomizes lines about how the lens moves.